**Runbook: disconnecting a departing customer from Claude Managed Agents vaults (beta)**

Use this runbook when an end user closes their account and agents should stop acting with that person's third-party credentials. A vault is the collection of credentials associated with one end user.

**1. Identify the vault.** At signup, our Python backend tagged each vault with our own user ID:

```python
vault = client.beta.vaults.create(
    display_name="Alice",
    metadata={"external_user_id": "usr_abc123"},
)
print(vault.id)  # "vlt_01ABC..."
```

The `metadata` argument is optional (C# and Go spell it `Metadata`), and it exists so that a vault can be mapped back to your user records. The create call returned the full record, with `id`, `created_at`, `updated_at` and `archived_at` among its fields.

**2. Leave the agent alone.** The vault reference is a per-session parameter. The product is managed at the `agent` resource level and users at the `session` resource level, so removing one user requires no edit to the shared agent.

**3. Delete to revoke.** Although a vault belongs to one person, its scope is the workspace. Any API key with workspace access can reference the vault and its credentials when creating a session. Access is revoked by deleting the vault, or by deleting a single credential if only one service is being disconnected.

**4. Don't plan on exporting secrets first.** The fields `token`, `access_token`, `refresh_token`, `client_secret` and `secret_value` are write-only and never appear in API responses.

**5. Handle transcripts as their own step.** Sessions are stateful, and a transcript persists until you delete it. The feature is not eligible for zero data retention (ZDR), except for self-hosted Managed Agents under Legacy ZDR.